Late on a Friday, a print shop's proofreading agent starts failing. Its sandbox script calls Claude with a key from a partner studio's Claude organization, and the on-call developer is about to paste in the print shop's own key to get jobs moving again.

He shouldn't. The agent runs on Claude Managed Agents (beta) in a cloud sandbox with `limited` networking, where the Claude API rejects some calls made with another organization's key. Anthropic warns against replacing that key with an API key or access token from the session's organization, which is the organization that runs the session.

The correct fix is to find the Claude API calls that the restrictions affect and move them out of the sandbox. If one can't be moved, he can check whether the print shop can trust the organization that owns its credential.